**Upstream value format in the MCP tunnel proxy's `routes`**

Each value in the `routes` map, which sends a subdomain or hostname to an upstream URL in MCP tunnels on Claude Platform (research preview), must be exactly `scheme://host:port`. The port is mandatory, and a path is not allowed.

```yaml
routes:
  wiki: http://10.0.0.5:8080
```

A value that includes a path is rejected when the configuration loads, with the error `invalid upstream (must be scheme://host:port)`.